The threat-model skill accompanies Anthropic's guide "Using LLMs to secure source code" (May 27, 2026) and works in two steps. Bootstrap derives a draft threat model from a team's code, CVEs and git history. Interview walks a system owner through Shostack's four questions to refine that draft. The skill outputs a `THREAT_MODEL.md` file, which is then used in the Discovery and Triage steps of the guide's find-and-fix loop.